Consider two Slack channels that were both set up by adding Claude in Slack, with no settings. Someone later attached a Claude Tag Bundle to the first. In the second, a person only chose a reply mode in Slack. In the beta Claude Tag API (Claude Enterprise only), that reply mode isn't a stored setting, even if a read returns it, and neither is the model that a code channel starts with. So if someone sets each channel up again in claude.ai while read-only mode is off, only the second is eligible for replacement, which gives it a new `slch_` ID.